**Lists and maps to JSON in the Anthropic Java SDK: is there a conversion step first?**

None is needed. `JsonValue.from(...)` accepts a Java `List` and gives you a JSON array, and it accepts a `Map` and gives you a JSON object. Collections can be nested, so a map whose values are lists becomes an object whose properties are arrays. `JsonValue` is the SDK's class for raw JSON values, and it lives in the `com.anthropic.core` package.

```java
import com.anthropic.core.JsonValue;
import java.util.List;
import java.util.Map;

// ["Hello", "World"]
JsonValue words = JsonValue.from(List.of("Hello", "World"));

// { "a": 1, "b": 2 }
JsonValue flat = JsonValue.from(Map.of("a", 1, "b", 2));

// { "a": [1, 2], "b": [3, 4] }
JsonValue nested = JsonValue.from(Map.of("a", List.of(1, 2), "b", List.of(3, 4)));
```